Wei maintains a repository whose `.mcp.json` runs a script to build login headers for an MCP server. The script reads `MY_REGISTRY_TOKEN`, and under Claude Code the variable is missing. He considers renaming it in lowercase.

That rename won't help. The script is a `headersHelper`, a command Claude Code runs at connection time to generate headers, and when a repository or plugin supplies one, Claude Code strips credentials from its environment. It removes every variable whose name looks like a credential, such as a name containing `TOKEN`, `SECRET`, `PASSWORD`, `KEY`, or `AUTH` in either letter case. Both `ANTHROPIC_API_KEY` and `MY_REGISTRY_TOKEN` match. Git's `GIT_CONFIG_KEY_<n>` variables are the exception and stay. Claude Code also removes a fixed list of credential variables whose names don't fit the pattern, such as `ANTHROPIC_CUSTOM_HEADERS`.

Wei's script should read the credential from a file or a credential store.